**I assumed the egress gateway swaps the placeholder wherever it turns up in a request. My agent passes the key as a query parameter and it fails. This is self-hosted Claude Managed Agents.**

The swap is narrower than that. An environment variable credential leaves a placeholder in the sandbox, and the gateway substitutes the real value only in a request header. URLs and request bodies never receive it, so a query parameter won't work.

Even among headers, the default is `Authorization` alone. If the service accepts its key in a different header, allow that header by listing it in `egress.swap_header_names`. For the Compose stack, use `CMA_EGRESS__SWAP_HEADER_NAMES` in `.env`. In either place, include `Authorization` in the list together with the headers that you add.